**Q: Does "lighter-touch" in the legal-clinic plugin mean drafts come out with no AI warnings at all?**

No. Under the lighter-touch supervision style in Anthropic's legal-clinic plugin, outputs still carry the standard AI-assisted label and verification prompts. What the style leaves out is any additional review gate: the plugin adds no review queue and no extra flags.

Supervision then happens through the clinic's existing structure, such as case rounds and one-on-ones, rather than through the plugin. Lighter-touch is one of three styles that the professor chooses from in the cold-start interview, the plugin's one-time setup. The others are a formal review queue and configurable flags with informal review.